# Decision guide: choosing workspace coverage for `anthropic_beta_telemetry_destination`

An `anthropic_beta_telemetry_destination` in the Anthropic Terraform provider (public beta) is an OpenTelemetry destination that belongs to an organization. Its `workspaces` argument determines which workspaces it covers, through three optional nested attributes: `all`, `exclude` and `include`.

**Every workspace, current and future?** Use `all`.

**Every workspace apart from a few?** Use `exclude` and name the ones to skip in `workspace_ids`.

**Only particular workspaces?** Use `include` with their IDs:

```terraform
resource "anthropic_beta_telemetry_destination" "example" {
  endpoint_url = "https://gateway.example.com"
  workspaces   = { include = { workspace_ids = ["wrkspc_..."] } }
}
```

In both `include` and `exclude`, `workspace_ids` is a set of up to 100 IDs of the form `wrkspc_...`, and their order makes no difference.

**No IDs yet?** The two modes behave in opposite ways when the IDs are missing. `include` then covers no workspace, while `exclude` covers all of them.

**Is one of the workspaces archived?** It cannot be added to either list. A workspace that is already on the list and is archived may remain there, but a replacement of the resource fails until you take that ID out of the configuration.

**Planning to track coverage changes through `updated_at`?** This read-only attribute gives the time of the last change to configuration or state, and it catches only some list changes. An update that changes the list moves it; adding or removing a single workspace on the destination's list does not. The timestamp also moves on any update that sets a header value, even an unchanged one, and it ignores changes to `delivery_health`, the attribute holding the most recent delivery results.